A financial model that needs both spreadsheet output and a firm's DCF method can be requested in one Claude Messages API call by mixing pre-built and uploaded Agent Skills. The Excel Skill goes by the short ID `xlsx`, while your own Skill goes by its `skill_01...` ID; the `type` value, `anthropic` or `custom`, says which is which. In Python:

```python
import anthropic

client = anthropic.Anthropic()
dcf_skill_id = "skill_01AbCdEfGhIjKlMnOpQrStUv"

response = client.messages.create(
    model="claude-opus-5-6",
    max_tokens=4096,
    container={
        "skills": [
            {"type": "anthropic", "skill_id": "xlsx", "version": "latest"},
            {"type": "custom", "skill_id": dcf_skill_id, "version": "latest"},
        ]
    },
    messages=[{"role": "user", "content": "Build a DCF valuation model for a SaaS company"}],
    tools=[{"type": "code_execution_20250825", "name": "code_execution"}],
)
```